**Q: My understanding is that the before and after runs have to use the very same model. Correct?**

Correct. The baseline step in Anthropic's single-agent-loop-kit skill has an instruction called "Pin the model." Claude writes the exact model id in `PLAN.md`, the plan file the skill keeps, and uses that id for every variant. A variant is a named version of the system being scored, such as `baseline` for the unchanged system. The skill's stated reason is that "A comparison across two models measures the models, not the change." The kit scores each change to a multi-agent system on the same eval before and after, and holding the model fixed keeps that comparison about the change.